**Q: I'm new to Claude Code plugins. Where in the plugin folder do I put a skill?**

Put it in the plugin's `skills/` directory, in a subdirectory of its own. According to the skill-development skill in Anthropic's plugin-dev plugin, `skills/` sits at the plugin's top level next to `.claude-plugin/` (which holds `plugin.json`), `commands/` and `agents/`. For a plugin called `my-plugin` with a skill called `my-skill`, the paths are:

```
my-plugin/.claude-plugin/plugin.json
my-plugin/commands/
my-plugin/agents/
my-plugin/skills/my-skill/SKILL.md
my-plugin/skills/my-skill/references/
my-plugin/skills/my-skill/examples/
my-plugin/skills/my-skill/scripts/
```

`SKILL.md` is the skill's required file, containing YAML frontmatter and Markdown instructions. The `references/`, `examples/` and `scripts/` directories sit beside it inside the skill's own folder.